**Handing off a bug, then adding a detail later**

Dmitri, a backend engineer, wants a login bug handled in the cloud while his terminal stays on other work. An hour later he remembers a detail and needs to pass it to that same job without starting a second one.

The Claude Code CLI flag `--cloud` covers both steps, and its behavior depends on the value it receives. Given a task description, it creates a new cloud session:

```bash
claude --cloud "Fix the login bug"
```

Given a session ID or a claude.ai/code URL, it queues a message into that existing session instead of creating one. Session IDs look like `session_...` or `cse_...`, and this follow-up form is used with `-p`. For the extra detail, Dmitri therefore runs `claude` with `-p`, gives `--cloud` the session's ID or URL, and supplies his message.